**The tool has run: which role sends its output back?**

After a Python application finishes executing a tool that Claude called, the output has to enter the conversation before the next Claude Messages API request. Order comes first: Claude's request, taken from `response.content`, is added as an `assistant` message, and the results follow it.

```python
tool_results = execute_tools(response.content)  # application-defined
messages.append({"role": "assistant", "content": response.content})
messages.append({"role": "user", "content": tool_results})
```

Although code produced the results and no person wrote them, the role that a manual loop assigns to them is `user`.